"Building Products on Claude Opus 4.7," an on-demand webinar from Anthropic, includes two live product demos. Solve Intelligence and Blitzy, the two customer companies featured, demonstrate how they have integrated Claude into their products. Anthropic describes the demos as showing "real workflows and real results," and lists them first among the things viewers will learn from the session.